**The tool runner as an iterable**

The tool runner, a beta feature of Anthropic's Python, TypeScript, C#, Go, Java, PHP and Ruby SDKs, is an iterable whose items are messages from Claude. Each iteration checks whether Claude requested a tool use. When it did, the runner runs that tool, sends the result to Claude automatically, and yields Claude's next message so your loop continues. In Java, where `runner` is a `BetaToolRunner`, iteration looks like this:

```java
for (BetaMessage message : runner) {
    IO.println(message);
}
```